A developer at a textbook publisher is writing friendly help text for an internal settings tool. One refusal has appeared with two different wordings, and he wonders whether they are separate problems.

Both belong to `bundle_attachment_not_supported`, a `400` error from the Claude Tag API (beta, Claude Enterprise organizations only). It concerns a Bundle, a set of instructions, repositories, plugins, credentials, and domain entries. One message names example attachments that the API doesn't support editing: the organization, an environment, a member's account, a project, a member's one-to-one chat with Claude, or an Enterprise Grid as a whole. It says that the bundle is edited in claude.ai. The other reads as follows, with braces around the varying part:

```text
bundle_id: the bundle has an attachment this API doesn't support editing; its {plugins or credentials} are edited in claude.ai
```

His help text sends users to claude.ai and notes that the API can still delete the Bundle's credentials.